# Self-test: file size and file content settings in Inference hooks

These questions concern the beta file checks in Inference hooks, through which a Claude Enterprise organization's AI security server rules on uploaded files.

**1. An Owner wants Largest file size (MB) at 45. Is that possible?**
No. The field takes whole numbers from 1 to 30, defaults to 30, and can only be lowered from there. One MB is 1,048,576 bytes, so a limit of 10 means 10,485,760 bytes.

**2. Must Check files be on to edit the limit?**
No, the value can be set while that switch is off. The limit applies only to covered files, because a file check doesn't cover every upload.

**3. The Owner types 10 and presses Enter. Is it saved?**
Yes. **Largest file size (MB)** and **File verdict timeout (ms)** save through Enter or **Save changes**, and **Discard** throws the edit away. **Files over the limit** differs: it saves the moment an option is chosen.

**4. With a limit of 10, what happens to a covered 12 MB file?**
Under **Block (default)** it is refused, unless shadow mode is active or the upload falls outside the rollout percentage. Under **Allow with no check** it passes without a file frame, which lets a member evade checking by enlarging a file.

**5. Check files is turned off and later back on. What happens to Send file content?**
Turning **Check files** off also turns it off and stops the size limit from applying. It remains off after **Check files** returns, until someone enables it again. It sends the whole file where the upload route can, so it belongs only with servers that need the bytes and accept bodies up to 64 MiB, or with a lowered size limit.